# The `model` attribute of `anthropic_beta_agent`

In the Anthropic Terraform provider, which is in public beta, the `anthropic_beta_agent` data source retrieves a Claude Managed Agents `agent`. Its `model` attribute reports the model identifier and configuration through four read-only fields.

The first, `id`, is a String naming the model that powers the agent. The other three describe how inference on that model is configured.

`effort` expresses how hard Claude works on each inference call. Five levels exist: `low`, `medium`, `high`, `xhigh` and `max`. The schema presents each level as its own nested attribute under `model.effort` rather than as a single string. The field is always present. When no effort was supplied for the agent, it was resolved to the per-model default at save time, so the default depends on which model the agent uses.

`inference_geo` is a String giving the geographic region for model inference. It can be unset, and in that case requests fall through to the workspace's `default_inference_geo`. The unset case is therefore handled differently from effort: effort is filled in when the agent is saved, whereas the region is left to a workspace setting.

`speed` is a String holding the inference speed mode, with two available values, "standard" and "fast". The default is "standard". Choosing "fast" provides significantly faster output token generation at premium pricing. Support for `fast` is not universal across models, and an invalid combination is rejected at create time.

All four fields are read-only in this data source, so they can be referenced but not set there.